**Q: I keep seeing "Windsor.ai for Local Business" in the Claude marketplace. What is it for, and who would use it?**

Windsor.ai for Local Business is a plugin listed in the Claude marketplace. Its purpose is to let you run the online presence of a local business from Claude, with Windsor.ai as the route to the business's accounts. It suits two kinds of user: someone looking after one local business, and an agency that manages many locations and wants to handle every one of them. According to its listing, the work covers reporting on Google Business Profile performance, answering Google reviews, publishing local posts and keeping details such as hours and photos current, with changes made after you approve them.